**Q: I do product marketing and care about the difference between how a rival talks and how it frames its product. Does the Marketing plugin's competitive-brief skill separate those?**

It does, in two parts of each competitor profile. Under the competitive-brief skill in Anthropic's knowledge-work-plugins repository, the messaging analysis records the competitor's primary tagline or headline, its core value proposition, 3-5 key messaging themes, a characterization of its tone and voice, and how it describes the problem it solves. The product/solution positioning part records how the competitor categorizes its product, the key features it emphasizes, the differentiators it claims and its pricing approach, the last only if publicly available.